**How much work is repeated after a miss**

Lesson progress and earlier quiz passes survive a failed attempt in Claude Academy, Anthropic's site for courses on AI and Claude. Suppose a learner works through every lesson, passes each lesson quiz, and then falls short at the very end. They don't restart the course or redo those lesson quizzes. Their remaining task is one item: another attempt at the final quiz.